After an incident, a support lead and a product owner disagree about blame. A customer had set two options, each sensible alone, and together they quietly stopped a security check from running. The product owner calls it the customer's mistake.

The Claude Security plugin for Claude Code draws this line in its Configuration Interaction Audit, stage 3 of the attack-surface-analysis skill. In the audit's reasoning, a single misconfigured option is an operator error. A pair of individually reasonable options that together silently disables enforcement is a product defect. The reason given is that "no operator can be expected to know the cross-product of every option against every other." By that reasoning the customer's case is a defect in the product, and such pairs are what the audit sets out to find.